**Q: Was Claude's text_editor tool exclusive to Anthropic's own API at launch? And what does integrating it involve?**

It was not exclusive. When Anthropic announced the `text_editor` tool on March 13, 2025, alongside its token-saving updates for Claude 3.7 Sonnet, the tool was available on the Anthropic API, Amazon Bedrock, and Google Cloud's Vertex AI. The tool lets Claude make targeted edits to specific portions of text in source code, documents, or research reports. Integration has two parts, according to Anthropic: the developer provides the tool in their API requests, and the developer's application handles the tool use responses that come back.